Hana manages devices for a game studio and assumed that a session on a remote server simply wouldn't open if its isolation for shell commands was broken. Then a developer kept working on a server where it wasn't running.

That is the expected behavior of SSH remote sessions in Claude Desktop, where Claude Code runs on the host. Claude Desktop 2.26454.0 or later asks Claude Code on the host whether the sandbox from the Claude Desktop policy is turned on and running. If the sandbox isn't confirmed, the session goes on, and shell commands can run outside the sandbox.

Hana has two stricter options. She can refuse sessions on a host where the policy's sandbox can't start by setting `sshHostSandboxUnavailable` to `refuse` in Claude Desktop's configuration, after updating devices first. She can also require the sandbox in the host's own Claude Code settings.